Keeping code documented automatically, diagnosing and fixing bugs, reviewing code and applying improvements, and moving files between formats share one requirement: Claude has to act on the files themselves. The same need arises when Claude is built into an IDE or another development tool. Direct work on a code base, across all of these workflows, is what Claude's text editor tool provides through the Messages API.